Every quarter Danielle, an administrator at a software firm, reviews her organization's credentials by hand in a spreadsheet. She wants a TypeScript script that finds the administrative keys, shows what kind each key is, and removes the stale ones.

Most of this is available in the Anthropic TypeScript SDK. Version 1.21.0, released on 2026-12-14, added listing Admin API keys, filtering the API key list by type and by principal, and the `key_type` field. It also added reading, updating and deleting Admin API keys. The removal step is the exception: version 1.24.0, released on 2026-12-21, removed the endpoint that deletes Admin API keys. Danielle can therefore script the inventory with the list, the filters and `key_type`, and she can read and update Admin API keys. She should leave the delete call out, even if she finds example code written in the week when it existed.